Two admins at different companies, both on Claude Enterprise plans, have staff in an all-company group and in smaller team groups, each with its own per-user monthly cap. They want opposite outcomes.

Grace, at a publishing house, wants a generous company-wide allowance with tighter budgets for interns and freelancers' coordinators. Raj, at a software startup, wants a cautious baseline for everyone and extra room for his data science team.

The Multi-group spend limit setting, found under "Member limit from groups" in Spending defaults, decides which limit applies to someone in several limited groups. Grace chooses "Lower group limit": a broad limit on the large group, with subgroups holding tighter budgets. Raj chooses "Higher group limit": a conservative baseline on the large group, with more headroom granted to specific teams. In both companies, a member's individual spend limit overrides any group limit.